**Q: A download finished while `zoom` was running. I know zoom results get no tab footer, so will Claude miss the download too?**

Claude will still see it. In the Claude API's browser use tool (`browser_toolset_20260801`), download entries in the `state_changes` array of a `browser_state` block render on every kind of member result, including `zoom` and tab-management results.

The API writes one line per entry, in the order you listed them. The lines come after the result's text with a blank line between, and before any Tab Context footer (the rendered tab listing). A result without a `text` block gets the lines as their own text block. A completion reads like this:

```text
Download completed with download_id: dl-1, URL: "https://example.com/pricing/price-list.csv". Saved to "/home/user/downloads/price-list.csv". Size: 48213 bytes.
```

Your own text doesn't need to describe the download.